Two implied multiples, EV/EBITDA and P/E, show what a bid says about a target's valuation. Reaching them starts with the per-share offer and its premium over the current share price, moves to equity value, and adds the net debt assumed to get enterprise value (EV). That sequence is the purchase price analysis table in the merger-model skill, which Anthropic publishes in the investment-banking plugin of its GitHub repository anthropics/financial-services.